An approver with ten minutes between meetings gets a confidentiality agreement flagged for his attention and needs to see quickly what to decide. The YELLOW output of the nda-review skill in Anthropic's commercial-legal plugin (claude-for-legal repository) opens with an executive summary of one-line actionable edits, such as "Strike non-solicit clause (Section 6)".

Each flagged item then gives its section, one line on what it is, and one line on why it was flagged: the playbook position it hits, or "playbook is silent on this". Legal risk and business friction ratings follow, along with a likely resolution of accept, push back on a named point, or depends on deal context. A table under "Everything else" lists the checks that passed. The next step is to ask the approver about the flagged items and route to signature if they're okay with it.